**Choosing how to expose often-referenced content over MCP**

Suppose a Model Context Protocol (MCP) server holds a report that rarely changes and that users mention often. The developer wants fewer API calls and wants the text present in the prompt context right away. Each of those conditions, static or semi-static content that is frequently referenced, a lower call count and immediate availability, points to the same MCP feature. The report is best exposed as a resource, which the application reads and places directly in the prompt.